**Q: What can the Claude Files API actually do? Is it upload-only?**

Uploading is one of four things that the Claude Files API handles:

1. **Upload:** send a file to Anthropic's secure storage and get back a unique `file_id`.
2. **Reference:** use that `file_id` in Messages requests in place of re-uploading the content.
3. **Download:** fetch files that were created by skills or by the code execution tool.
4. **Manage:** list your files, retrieve one, or delete one.

Download is narrower than the other operations. It covers only files that skills or the code execution tool produce, so a file that you uploaded yourself cannot be downloaded again through the API.